Google Cloud customers have two offerings to tell apart, Claude Models on Google Cloud (Anthropic managed) and Claude Models on Google Cloud (Google managed), and both were included when the newest Claude API version was released. So were Microsoft Foundry, Claude Platform on AWS, and the Claude API itself. Amazon Bedrock was included as well, though just for Claude 4.7 and later models. The version in question is `2026-10-21`.